**We're weighing models for an automation project, and I'm curious what speed target AES had in mind for its audits. Did they say?**

They did. Performance was a critical factor when AES, the global energy company, chose Claude on Google Cloud for its internal safety audits, and the company cared about both speed and accuracy. Dr. Marwan Sherri, Data Scientist at AES, put it this way in Anthropic's case study: "Claude is accurate and quick. We need this process to be 100 times faster than a human." The 100-times figure is the requirement Sherri stated for the audit process, and "accurate and quick" is his own assessment of Claude.